# Worked example: a browser agent that inspects pages, with memory

A developer uses the Claude Messages API to build a tool that examines a staging website. The model should be offered the page-reading operations, should keep basic clicking and scrolling, and should not be offered form entry, uploads or script execution.

The browser toolset (`browser_toolset_20260801`) makes each operation a member with its own key in `configs`, so the developer sorts members into groups.

**Reading and viewing.** The group consists of `find`, `read_page`, `get_page_text`, `read_console`, `read_network`, `screenshot` and `zoom`. Defaults vary by member, so the developer explicitly enables the four that the job relies on.

**Pointer and scrolling.** These twelve members are `left_click`, `right_click`, `middle_click`, `double_click`, `triple_click`, `left_click_drag`, `left_mouse_down`, `left_mouse_up`, `mouse_move`, `hover`, `scroll` and `scroll_to`. The developer enables `left_click` and `scroll`, disables `left_click_drag`, and gives the others no key.

**Input and timing.** Here the members are `type`, `key`, `hold_key`, `form_input`, `file_upload`, `javascript_exec` and `wait`. Four are disabled.

The memory tool joins as a second entry. Its `allowed_callers` array is set to `"direct"`, and the other accepted values are `"code_execution_20250825"`, `"code_execution_20260120"` and `"code_execution_20260521"`. The remaining optional fields (`cache_control`, `defer_loading`, `input_examples` and `strict`) are omitted.

```json
[
  {
    "type": "browser_toolset_20260801",
    "configs": {
      "read_page": { "enabled": true },
      "get_page_text": { "enabled": true },
      "read_console": { "enabled": true },
      "read_network": { "enabled": true },
      "left_click": { "enabled": true },
      "scroll": { "enabled": true },
      "left_click_drag": { "enabled": false },
      "type": { "enabled": false },
      "form_input": { "enabled": false },
      "file_upload": { "enabled": false },
      "javascript_exec": { "enabled": false }
    }
  },
  {
    "type": "memory_20250818",
    "name": "memory",
    "allowed_callers": ["direct"]
  }
]
```